**Code review: a recovery script for the Managed Agents sandbox chart**

An engineer submitted this script to recover one self-hosted Claude Managed Agents environment. Google Kubernetes Engine (GKE) had removed the Agent Sandbox `v1alpha1` API before the environment was switched to `v1beta1`. The team runs Helm 4, and the environment was first installed from the release archive's Kustomize overlay.

```bash
kubectl -n cma delete sandboxtemplates,sandboxwarmpools --all
kubectl -n cma delete secret -l owner=helm,name=cma
helm install cma kubernetes/chart --namespace cma -f cma-values.yaml --wait \
  || helm uninstall cma --namespace cma
```

The same change removes `gke.sandboxAPIVersion` from `cma-values.yaml` and edits an `egress` value.

**Approach: approved.** The description reports that `helm upgrade` failed with `no matches for kind "SandboxTemplate"`, which is the failure that a reinstall remedies. Please confirm that `kubectl api-versions | grep agents.x-k8s.io` no longer lists `v1alpha1`, because the reinstall must wait for that.

**Blocking: the `helm uninstall` fallback.** It deletes the sandboxes' network policies. After a failed install, fix the cause and repeat the commands, adding `--force-conflicts` to `helm install` if `.spec.replicas` is the only conflict.

**Blocking: a missing flag.** Helm 4 combined with a Kustomize-overlay origin calls for `--server-side=false` on `helm install`.

**Blocking: the `egress` edit.** Revert it. Reinstalling doesn't remove old policies, so no other `egress` or `gke` value should change. Removing `gke.sandboxAPIVersion` is correct. Also check that any `image.tag` or `image.references` matches the server's release.

**Missing: the restart and follow-up.** Restart the deployments, and update the owner references afterward.

The corrected script runs from the top directory of the server's release archive. Another environment would use its own namespace, values files, `--set` options, and Helm release, including in `name=cma`:

```bash
kubectl -n cma delete sandboxtemplates,sandboxwarmpools --all
kubectl -n cma delete secret -l owner=helm,name=cma
helm install cma kubernetes/chart --namespace cma -f cma-values.yaml --wait --server-side=false
kubectl -n cma rollout restart deployment
```